**A covering analyst needs fresh names before Monday**

An equity analyst at a small fund has been asked to bring a few new stocks to next week's meeting. Her usual watchlist has gone stale, and she wants a quick way to get Claude to turn up candidates.

The `/screen` slash command is built for this job. It belongs to the equity-research vertical plugin in Anthropic's GitHub repository anthropics/financial-services, where vertical plugins bundle skills, slash commands and data connectors by financial-services area. The command is defined in `plugins/vertical-plugins/equity-research/commands/screen.md`, and its description reads "Run a stock screen or generate investment ideas".

She types:

```
/screen undervalued midcap tech
```

The repository's README states that nothing in it is investment advice and that its agents draft analyst work product for review by a qualified professional. She therefore checks the results herself before presenting any name.